Checking where a signature request stands, sending a reminder, calling the request off, and downloading the signed PDF can all be done from Claude with the RIA Sign plugin. In RIA Sign these requests are called envelopes. The plugin, which handles electronic signing via WhatsApp, also produces lists of the user's contacts, templates and usage.